**We want Claude Tag to always follow our team's report format. Where do we put that so it sticks, and who's allowed to?**

Use custom instructions. In Claude Tag, these are standing guidance, such as team conventions or output formats, that Claude reads in every session at a scope (a channel, a workspace, or the whole organization). They outrank channel memory, so a remembered fact won't override them.

Who can write them depends on the scope:

- An **Owner** can set them for any scope.
- A **Claude Tag admin** can set them for workspace and channel scopes.
- **Channel members** can set them for the channel scope, from the channel's Configure page.

For a format that applies to one team, the channel scope is the natural fit.